Tribal knowledge, such as a top AE's renewal prep playbook or the checklist a senior counsel runs on every MSA, can be turned into organizational infrastructure that the whole team uses. Everyone then follows one playbook, which raises consistency, and each refinement by the team compounds its value. Anthropic's deployment guide makes this argument about scale and names the mechanism: encoding the expert's workflow as a skill in Claude Cowork.